Mei, an analyst at a publishing house, wants to backfill a chart of Claude token consumption as far into the past as possible. Her script's first request begins in November 2025, and she needs to know how far back she can really go.

On the Claude API's beta endpoint `GET /v1/organizations/analytics/usage`, the required `starting_at` parameter sets the inclusive start of the range as a timezone-aware RFC 3339 timestamp. Two limits apply. It must be no earlier than 2026-01-01T00:00:00Z, which rules out Mei's November date. On the first page of results, it must also fall on a UTC day no more than 456 days before the current UTC day.

```
GET /v1/organizations/analytics/usage?starting_at=2026-01-01T00:00:00Z
```

That request is valid only while January 1, 2026 is within the 456 days. It needs a `read:analytics` API key or an Admin API key; HIPAA-readiness organizations receive a 400.